An MCP server that adds or drops a tool in the middle of a conversation can cause the next Messages API request to fail on Claude Sonnet 5.6, even though the application edited no messages. Leaving an empty thinking block out of the history can have the same effect. In each case, the API checks that the system prompt, tools, and messages ahead of a returned thinking block are unchanged. A failed check yields, by default, the 400 error described as "bound to a different conversation."